`usage.input_tokens` and its top-level siblings, including `output_tokens` and `cache_read_input_tokens`, add up executor iterations and nothing else when the Claude API's beta advisor tool is in use. The advisor model's tokens are left out because they carry a different rate. For example, executor iterations of 412 and 1,348 input tokens give a top-level `input_tokens` of 1,760, and an advisor call's 823 input tokens are not included. Since the executor re-sends the growing conversation each iteration, the sum is larger than any single prompt. Cost tracking should read `usage.iterations`.